Everyone working on an eval for a Claude app has to agree on what "the app" means for the feature under test. The way to settle it is to find the code where a user's input goes in and the important output comes out, whether that is a function, an endpoint or a script. Reading it reveals the system prompt, the tools, the model and the provider, plus whether the result is a file, a tool trajectory, JSON or text. This code is the flow's entry point.